**Where an unredacted path or a runner's secret goes to Anthropic**

A request's path can reach Anthropic unredacted, minus its query string, from a Claude Code setup that uses a self-hosted Agent Proxy. The secret that a runner starts with also reaches Anthropic at the moment the runner registers; a runner is a pod, VM, or container that takes a session. Both travel in the proxy's token redemption calls to Anthropic.